If you have a bucket ready but no encryption key of your own, you already have the cloud resource that's mandatory. On Claude Platform on AWS, the beta Enterprise Frontier Safeguards feature needs a bucket that belongs to you, but it treats your key as optional and falls back to an Anthropic-managed key. The reverse doesn't work, since a key can't stand in for the missing bucket. Both resources are added in the Claude Console on the Data retention page, after choosing **Organization** at the top.